The Windows Meeting SDK service-quality guide in the Zoom plugin for Claude lists five use cases for monitoring meeting connection quality. User notifications alert users when their connection quality drops. Adaptive quality automatically lowers video resolution when quality is poor. Debugging means logging quality metrics for troubleshooting. Analytics means tracking meeting quality metrics for analysis. Bot health monitoring ensures that a bot has a stable connection before processing.